A ticket at a floor-plan design startup asks for one per-tool streaming setting to be enabled on the function Claude uses to draw rooms. The Go developer has already handed that function to the SDK's automatic loop and sees no place for the setting in that list.

The setting is `EagerInputStreaming`, and the loop is the Claude API Go SDK's beta streaming tool runner, `client.Beta.Messages.NewToolRunnerStreaming(tools, anthropic.BetaToolRunnerParams{BetaMessageNewParams: params, MaxIterations: 5})`. The drawing tool stays in `tools`, the `[]anthropic.BetaTool`, and is described a second time in the request. The developer adds a `BetaToolParam` to `params.Tools` that carries the `EagerInputStreaming` field together with the values returned by the tool's `Name()`, `Description()` and `InputSchema()`.

One warning comes with this setup: the runner doesn't validate the tool's input against the schema. The handler, meaning the function that executes the tool, has to check the room data itself before drawing.